**Q: I'm testing a CSV analysis Agent Skill. My negative cases are "Write a fibonacci function" and "What's the weather today?" Good enough?**

Both are weak. The fibonacci prompt is obviously irrelevant and tests nothing, and the weather prompt has no keyword overlap with the skill, which makes it too easy. Use near-misses instead, meaning prompts that share keywords or concepts with the skill but need something else. Two strong examples:

- `"I need to update the formulas in my Excel budget spreadsheet"` shares the "spreadsheet" and "data" concepts, but it needs Excel editing, not CSV analysis.
- `"can you write a python script that reads a csv and uploads each row to our postgres database"` involves CSV, but the task is database ETL, not analysis.

Prompts like these show whether your description is precise.